Footnotes under an answer about a fetched text page need a title, a quotation and a position. With citations enabled on the Claude API's web fetch tool, a text block can provide all three: `document_title` (alongside `document_index`), `cited_text`, and the character range from `start_char_index` to `end_char_index`. They arrive together in the block's `citations` array as an entry of type `char_location`.

```json
{
  "text": "the main argument presented is that artificial intelligence will transform healthcare",
  "type": "text",
  "citations": [
    {
      "type": "char_location",
      "document_index": 0,
      "document_title": "Article Title",
      "start_char_index": 1234,
      "end_char_index": 1456,
      "cited_text": "Artificial intelligence is poised to revolutionize healthcare delivery..."
    }
  ]
}
```